When a Model Context Protocol (MCP) proposal changes state, three places should reflect it: a comment on the pull request announces the change, the PR labels match the new state, and the `Status` field in the SEP markdown file is correct. All three tasks belong to the SEP's sponsor, the Core Maintainer or Maintainer who champions it. Managing status transitions is listed among the sponsor responsibilities in SEP-1850, accepted on 2025-11-28.